A franchise restaurant group's developer is automating setup for each new regional team in its Claude Enterprise organization. Her plan has the script create a plugin marketplace per region, link it to a Git repository, and remove it if the region closes. She searches for the endpoints and finds none.

They do not exist in the Plugins API. Marketplaces are created, connected to repositories, and deleted in claude.ai, so those three steps stay out of her script. The Plugins API handles the work around them, using an Enterprise Admin API key. Before connection, the script can check content with `POST /v1/organizations/plugin_marketplaces/validate_repository`. Once the marketplace exists, it can find the ID with `GET /v1/organizations/plugin_marketplaces` and set the default installation setting for its plugins with `POST /v1/organizations/plugin_marketplaces/{marketplace_id}`.